**Short remarks show, long ones vanish: text between Claude Opus 5.6 tool calls**

During a tool-using task, a brief line from Claude Opus 5.6 between two calls reaches the application in a `text` block. A passage beyond a sentence or two doesn't appear under default settings. Length is the dividing line: the longer passage counts as a progress update, and it is hidden together with the model's reasoning. The reason is the Messages API default for this model, in which `thinking` blocks are returned empty.